**Annotated script: one new value, one tagged project (Python SDK)**

The script below uses the beta Admin API for project tags, the labels that a Claude Enterprise organization attaches to claude.ai projects. It needs an Enterprise Admin API key in `ANTHROPIC_API_KEY` with the `write:project_tags` scope. The SDK sends the `ce-project-tags-2026-10-09` beta header.

```python
import anthropic

client = anthropic.Anthropic()

# (1)
tag_value = client.beta.organization.apps.project_tag_keys.values.create(
    "tkey_011CApj74oBi3YEPAowfXi4W",
    value="CC-4410",
)
print(tag_value.value)

# (2)
project_tags = client.beta.organization.apps.projects.tags.update(
    "claude_proj_01KGp4eZNug9ri4kE35RSppq",
    tags={"cost_code": "CC-4410", "team": "research"},
)

# (3)
for key, value in project_tags.tags.items():
    print(f"{key}: {value}")
```

**(1)** A tag key is a reporting category. This step matters only when the key accepts just the values on its own list and `CC-4410` isn't among them. Each request carries a single value. Running the line twice does no harm, since an existing value is returned untouched as a `project_tag_value` object with `project_tag_key_id`, `value`, `created_at` and `archived_at`. A timestamp in `archived_at`, where `null` would normally be, marks the value as archived. The whole organization can see key names and values, so never put sensitive information in them.

**(1) compared with (2)** The same category is addressed in two ways. Adding a value uses the key's `tkey_` ID. Setting a tag uses the key's name, `cost_code`, inside the `tags` map.

**(2)** Two tags are written by one request. Any tag that the map doesn't mention keeps its value. Should the API refuse either tag, the project stays exactly as it was.

**(3)** The result has type `project_tags` and contains `claude_project_id` plus the full `tags` map. The loop therefore prints everything the project now carries, including tags that this script never touched.